**Game dialogue sessions through InvokeModel**

A game studio's writers draft character dialogue with Claude in day-long threads, served by Amazon Bedrock (bedrock-runtime). A home-made script deletes the oldest lines when threads grow, and characters lose their backstory.

Background compaction can replace the script. A separate request summarizes the older messages while writers continue on the full history, and the returned compaction block then takes those messages' place. On bedrock-runtime the feature is in beta and available through the InvokeModel API. The beta name, `compact-2026-09-04`, is sent in the request body there.

The studio's model must be one of those listed for bedrock-runtime: Claude Fable 5.2, 5.1 or 5; Mythos 5.2 or 5.1; Opus 5.6, 5.5, 5, 4.8, 4.7 or 4.6; Sonnet 5.6, 5.5, 5 or 4.6; or Haiku 5.5. Claude Mythos 5 and Claude Mythos Preview are absent from this list.